`client.messages.batches` is the namespace for batch processing in the Anthropic TypeScript SDK. Its `create` method takes a `requests` array. Every object in the array has a `custom_id` identifier and a `params` object, which is exactly the same as a standard Messages API request.

```typescript
const batch = await client.messages.batches.create({
  requests: [
    {
      custom_id: "my-first-request",
      params: {
        model: "claude-opus-5-6",
        max_tokens: 1024,
        messages: [{ role: "user", content: "Hello, world" }]
      }
    }
  ]
});
```